Three real previews next to one gray "Show Image" rectangle can make a business owner doubt the whole carousel, including the three designs that are fine. The broken fourth design may come from a Canva job error, a preview URL that expired, or a placeholder that rendered in place of real content. That loss of trust is the reason the gotchas file for Anthropic's canva-creator skill (small-business plugin, knowledge-work-plugins repository) marks presenting a partial carousel as bad practice.